**Team logging standard: recording Claude API request IDs across seven SDK languages**

*Rule.* Every service logs the request ID of each Claude API call, whether the call succeeds or fails.

*Reason.* Anthropic support can resolve an issue faster when a ticket names the specific request. The ID looks like `req_018EeWyXxfu5pfWkrYcMdjWG`. It arrives in the unique `request-id` header of every response, and error response bodies repeat it as `request_id`. On Claude Platform on AWS, `request-id` is the secondary of two IDs, yet it remains the one that belongs in Anthropic support tickets.

*TypeScript and Rust services.* These SDKs put the ID on top-level response objects, as `_request_id` in TypeScript and `request_id()` in Rust. On an SDK error, read `requestID` in TypeScript and call `request_id()` in Rust. For other headers, use `.withResponse()` and `.with_response()` respectively.

*C#, Go, Java and PHP services.* After a successful call, the ID comes from the raw-response accessor, which is the SDK feature for reading response headers. The same accessor reads `anthropic-organization-id` and `anthropic-workspace-id`.

| SDK | Raw-response accessor | ID on an SDK error |
| --- | --- | --- |
| C# | `WithRawResponse` | `RequestID` |
| Go | `option.WithResponseInto()` | `RequestID` |
| Java | `.withRawResponse()` | `requestId()` |
| PHP | `->raw` | `getRequestID()` |

*Ruby services.* Ruby is the exception among the SDKs. Middleware, not a raw-response accessor, reads the ID of a successful call and any other header. A Ruby SDK error carries the ID as `request_id`.

*Reviewer check.* Reject a change that logs the ID on only one of the two paths.